**Q: I'm teaching myself statistics and I worry that if Claude just hands me solutions I'll never really learn it. Is there a way to use it more like a tutor?**

Ask for exactly that. You can tell Claude, Anthropic's AI assistant, to guide your reasoning process rather than provide answers, which helps develop critical thinking skills. A request such as "Don't give me the solution; guide me while I work it out" sets this up for a statistics problem. Claude can also adapt to your learning style and pace, so say when you want to go slower or prefer a different kind of explanation. The same holds when you are picking up any new skill, exploring an unfamiliar domain or working through a complex challenge.